**Labels, lead-ins and stale context: a shared remedy**

Picking from a fixed label set, skipping an opening phrase and refreshing an agent's context look unrelated, yet developers once solved all of them by prefilling, that is, by writing the start of Claude's assistant message. Claude 4.6 and later models and Claude Mythos Preview fail such requests with a 400 error on the last assistant turn. Tools offer a path for each: valid labels go in a tool's enum field, tool calling avoids the preamble, and context-containing tools hydrate a complex agentic system.